**Worked example: tightening a bug escalation**

Suppose a support agent runs the customer-escalation skill from Anthropic's customer-support plugin on a data export problem. The skill packages an issue for engineering, product or leadership, and one of its own sample invocations fits the case:

```
/customer-escalation Data export is missing rows — 3 customers reported this week
```

Imagine that the agent's first note to engineering had read only, "Exports look broken, and this is urgent." Measured against the skill's best practices, the note has several gaps.

**Impact.** The note gives no numbers. The skill says to quantify impact every time, since an escalation that stays vague gets deprioritized. The revision states that three customers reported missing rows this week.

**Reproduction steps.** Missing rows point to a bug, and for bugs the skill ranks reproduction steps, the sequence that triggers the fault, as the #1 thing engineering needs. The agent adds them.

**The ask.** Nothing in the note says what engineering should do. The skill treats "investigate," "fix" and "decide" as separate requests. With the cause still unknown in this example, the agent asks engineering to investigate.

**The deadline.** Calling the matter urgent is not enough, because the skill considers urgency ambiguous when no deadline accompanies it. The agent picks a date and states it in the brief.

Sending the brief does not end the agent's part. Under the skill's guidance, support keeps ownership of the customer relationship even though the technical issue now sits with engineering, and the agent follows up proactively instead of waiting for engineering to make contact.